An open ban makes a Claude API user profile `banned`, any other open action makes it `restricted`, and a profile with no open action is `unrestricted`. That summary is the `enforcement_status` field, and code should handle a value outside those three as `restricted`. For each open action's `id`, `reason`, `opened_at`, `expires_at` (or `null`), and `type` of `restriction` or `ban`, read `enforcement_actions`. Neither field is returned when `anthropic-beta` has `user-profiles-2026-09-04` or an earlier user profiles beta.